**Team plan, Apple silicon Mac. How do I take Claude Science out of the VM, and is it per chat?**

The switch is **Run directly on this Mac**, and it isn't per chat: it applies to all your Claude Science chats on that Mac. To turn it on:

1. Open a chat that uses your Mac.
2. Select **Compute**.
3. Select your Mac.
4. Turn on **Run directly on this Mac**.

On Team and Enterprise plans, you need Claude desktop app version 19.28495 or later, and an Owner must allow it. On other plans, version 19.9903 or later is enough.

Code then runs in a sandbox and can use your installed software, but your files are less protected than in the virtual machine.